**`ApiErrorKind::RateLimit` in the Claude API Rust SDK**

`ApiErrorKind::RateLimit` is the kind that an API error reports when a request was rate limited. It is compared with `error.kind()` in a match guard on the `CallError::Api` variant. Both types are imported from the root of the `anthropic` crate.

```rust
use anthropic::{ApiErrorKind, CallError};

match client.messages().create(params).await {
    Ok(message) => println!("{}", message.text()),
    Err(CallError::Api(error)) if error.kind() == ApiErrorKind::RateLimit => {
        eprintln!("Rate limited: {error}");
    }
    Err(error) => return Err(error.into()),
}
```

Here `client` is an `anthropic::Client` and `params` a `MessageCreateParams`. API errors of any other kind fail the guard and fall through to the last arm.